The `organization_id` query parameter of List Plugin Versions (`GET /v1/organizations/plugins/{plugin_id}/versions`) lets a parent-wide `read:org_audit` or `read:compliance_org_data` key select a child organization, and it can fail in two ways. A value that is neither a UUID nor an `org_`-prefixed ID returns a 400. An organization that is not a child of the key's parent, or one where the Claude Plugins API is not available, returns a 404. That API is available only to Claude Enterprise organizations without HIPAA readiness enabled.